A hotel chain's platform group is choosing a language for the program that will sit in its own sandbox and answer an agent's room-availability lookups. The group would rather use ready-made code than write the program from scratch, and the agent must keep its standard tools as well.

For self-hosted sandboxes in Claude Managed Agents (beta), the ready-made piece is the SDK worker, `EnvironmentWorker`. Only the Python, TypeScript and Go SDKs include it, so the choice is among those three. The availability lookup is a custom tool, one that the group's own code runs, and it is passed alongside the built-in toolset through the worker's `tools` factory, called `ToolsFunc` in Go. With a Python tool named `check_room_availability`, the argument looks like this:

```python
tools=lambda env: [*beta_agent_toolset_20260401(env), check_room_availability]
```